The guidance Claude has in a customer support team's Slack channel contains paragraphs that the team lead never wrote. She wants to know where each piece came from and in what order the pieces were stitched together.

In Claude Tag, instructions add up: the text from every settings level that sets it is joined, broadest first. The Anthropic Terraform provider's `anthropic_beta_claude_tag_slack_channels` data source (the provider is in public beta) reflects this in `items.sources.instructions`. The other five members of `sources` are single Attributes, but this one is an Attributes List. It names every level contributing text, broadest first, in the order the text is joined. When no level contributes, the list is empty.

```hcl
data "anthropic_beta_claude_tag_slack_channels" "support" {
  slack_workspace_id = "T0123ABCD"
  slack_channel_id   = "C0456EFGH"
  include_inherited  = true
}

output "instruction_levels" {
  value = data.anthropic_beta_claude_tag_slack_channels.support.items[*].sources.instructions
}
```